**Q: To decide when to summarize my Claude chat history, I compare `usage.input_tokens` with my limit. That's the size of the conversation, right?**

Not on its own. The manual compaction pattern in the Claude Cookbook (November 2025), written for the Anthropic Python SDK, adds the cache tokens and the output tokens as well. All four numbers come from `response.usage` on the result of `client.messages.create`:

```python
usage = response.usage

total_input_tokens = (
    usage.input_tokens
    + (usage.cache_creation_input_tokens or 0)
    + (usage.cache_read_input_tokens or 0)
)
total_tokens = total_input_tokens + usage.output_tokens
```

`cache_creation_input_tokens` counts cache writes and `cache_read_input_tokens` counts cache reads, and `or 0` treats an empty value as zero. Run this after every response. Compare `total_tokens` with your threshold, and replace the history with a summary when the total exceeds it.